A developer whose Claude API application takes too long to finish each task can ask the claude-api skill for help in two ways. One is to describe the latency problem in ordinary language. The other is to name the workflow directly and add the request after it, whether that is a file path, an idea worth trying, a target to hit, or something to answer:

```
/claude-api latency-optimize
```

Both routes are handled alike, and the words supplied become the starting point of the work, so they need not be repeated.